**How do existing sandbox objects get stored as `v1beta1` when migrating self-hosted Claude Managed Agents on GKE?**

Step 4 of the Agent Sandbox move applies an empty merge patch to every object of four types, across the cluster. Migrate other applications' Agent Sandbox objects first, then run:

```bash
for type in sandboxes.agents.x-k8s.io sandboxclaims.extensions.agents.x-k8s.io \
  sandboxtemplates.extensions.agents.x-k8s.io \
  sandboxwarmpools.extensions.agents.x-k8s.io; do
  kubectl get "$type" -A \
    -o jsonpath='{range .items[*]}{.metadata.namespace} {.metadata.name}{"\n"}{end}' |
    while read -r namespace name; do
      kubectl -n "$namespace" patch "$type" "$name" --type=merge -p '{}'
    done
done
```

When a patch is refused, fix the cause and run the loop again. You're finished when each output line ends in `patched (no change)`.